A cloud environment with limited networking and package managers allowed only has to be set up one time in Claude Managed Agents (beta). Later sessions share it, and they share a single agent too. This Python snippet opens two sessions on an existing `agent`, both using the environment returned by `client.beta.environments.create`:

```python
environment = client.beta.environments.create(
    name="weather-env",
    config={
        "type": "cloud",
        "networking": {"type": "limited", "allow_package_managers": True},
    },
)
ref = {"type": "agent", "id": agent.id, "version": agent.version}

first = client.beta.sessions.create(agent=ref, environment_id=environment.id)
second = client.beta.sessions.create(agent=ref, environment_id=environment.id)
```